**Zoom token error. First thing to check?**

Work out what kind of app you built and what kind of token it is sending. That is step one of the triage checklist in the Token and Scope Troubleshooting guide that ships with the Zoom plugin for Claude. It asks two questions. The app type may be Server-to-Server OAuth, a General App (User OAuth), a Chatbot, Meeting SDK or Video SDK. The token may be a user OAuth access token, an S2S (Server-to-Server) OAuth access token, a bot token or an SDK JWT. Only after you have both answers does the checklist move on to the exact endpoint and operation that failed.